The Drata plugin for Claude has seven list tools apart from those for evidence and vendors. Its Claude marketplace listing names them as `Drata_listDevices`, `Drata_listPersonnel`, `Drata_listPersonnelGroups`, `Drata_listPolicies`, `Drata_listRequirements`, `Drata_listRiskRegisters` and `Drata_listWorkspaces`. Each name ends with the kind of record that the tool lists from the Drata platform, such as devices, policies or workspaces.